**Configuring `boto3` to sign upload URLs for Claude**

In Python, `boto3` can sign the upload URLs that a remote MCP server returns to Claude under the experimental `io.modelcontextprotocol/files` extension. The client should be created with the bucket's region and this configuration:

```python
Config(signature_version="s3v4", s3={"addressing_style": "virtual"})
```

In some regions, the default signature covers neither `Content-Length` nor the write-once header, such as `If-None-Match: *`. The bucket's name should contain no dot, because a dot puts the URL on a host that all customers share.